`claude plugin update` in Claude Code accepts a bare plugin name, meaning one without the `@marketplace` suffix, and matches it against the plugins you have installed. The shortcut stops working when the name is ambiguous. If installed plugins from different marketplaces share it, the command refuses to update and lists the qualified `plugin-name@marketplace-name` commands you can run instead.

```bash
claude plugin update formatter
```